**Design note: a weekly memory cleanup with Managed Agents dreams**

*Goal.* A coding agent built on Claude Managed Agents accumulates duplicate and stale entries in its memory store. A weekly dream, an asynchronous job that combines the store with past session transcripts, will produce a reorganized store for review. Dreams are in research preview on the Claude API.

*Model choice.* Support covers four families. The Opus options are Claude Opus 4.7, 4.8, 5, 5.5 and 5.6. The Sonnet options are Claude Sonnet 4.6, 5, 5.5 and 5.6. Claude Fable is supported in versions 5, 5.1 and 5.2, and Claude Haiku in version 5.5. The job will start on Claude Opus 5.6 (`claude-opus-5-6`).

*Pricing consequence.* Whichever model the job selects sets the price, because a dream pays that model's standard API token rates. Switching the job to Claude Sonnet 5.6 (`claude-sonnet-5-6`) would put it on the Claude Sonnet 5.6 rates.

*Throughput.* Dream creation falls under default rate limits for the duration of the research preview. Should the design later expand to many agents and need more headroom, higher limits are requested from support at https://support.claude.com.

*Data handling status, recorded for reference.* Dreams carry no HIPAA eligibility, and the same holds for every Managed Agents sub-feature. They are not eligible for zero data retention (ZDR) either, with self-hosted Managed Agents under Legacy ZDR as the exception. The endpoints to which these terms apply are `/v1/sessions`, `/v1/environments` and `/v1/agents`.